At a logistics company, the finance director has a worry. Several departments want to build their own analytics workflows in Claude, and she fears that operations, sales and finance will each arrive at the monthly review with figures that disagree.

The Omni Analytics plugin in the Claude marketplace addresses this concern in its own description. The plugin lets people ask business questions through Omni's semantic model, build dashboards and custom apps, and set up schedules and routines. Its listing says: "Every workflow you build in Claude draws on the same governed data, so analytics stays consistent across your organization." The reasoning is that separate workflows share one body of governed data, and consistency follows from that shared basis. The director should read this as the listing's claim, and as one about workflows built in Claude with the Omni Analytics plugin.